A meal-planning agent uses the Claude SDK's tool runner along with automatic retries on a backup model. When a follow-up turn is refused, the retry dies with `thread_fingerprint_mismatch`, although the developer never set up a thread.

Two behaviors collide here. The client-side refusal fallback middleware (beta; Python, TypeScript, C#, Go, Java, PHP, Ruby) retries a refusal by swapping `model`, and it leaves `thread` on the request. A message thread, however, stays on a single model. The retry of a request that continues a thread names a different model, so it fails with that error.

The thread came from the tool runner, which uses one by default. To fix it, turn off the tool runner's thread. For direct Create a Message calls that go through the middleware, omit `thread` from the request.